The head of operations at a mid-sized architecture firm rolled out Claude months ago. Helen suspects that staff use it daily, yet when she asks in meetings, people go quiet. One junior designer admitted privately that saying so felt frightening.

That silence matters for her goal. Transparency is key for an organization to become fluent with AI, and if disclosing AI use feels scary, the environment is unlikely to be conducive to transformation.

The practice that fits is the AI diligence statement, a transparent note on AI's role in a piece of work combined with the author's commitment to own the result. Such statements only work if people feel safe writing them, and leaders set the tone. Helen can include one on her own deliverables, describing how Claude helped and what she changed during review, which signals that disclosure is a professional norm and not an admission of weakness.